An IT administrator hears that a new labeling feature in Claude has been switched on for his company without anyone requesting it. He wonders whether employees will find something different when they sign in, and what step would actually put it to use.

The feature is Project tags, which lets people mark projects, chats, and sessions with codes such as charge codes and see most of their spend by tag. Anthropic turns it on automatically for eligible Claude Enterprise organizations. Being on has no effect by itself: nothing changes until an Owner creates a tag.

To take that step, an Owner goes to Organization settings > Organization > Tags and selects Create tag. Until an Owner at his company does so, the administrator has no change to explain to staff.